Suppose every step of a job for Claude happens within webpages and never touches another desktop application. The computer use tool, which works through screenshots and mouse and keyboard input on a desktop, is not the closest match in that case. A tool that reads and acts on the page directly, without needing a full desktop, suits the work better, and on Claude Platform that is the browser use tool.